# How to Check and Close a Vendor Review in the commercial-legal Plugin

Anthropic's commercial-legal plugin, part of the claude-for-legal repository, includes a skill named `vendor-agreement-review` that compares an inbound vendor contract with a legal team's own playbook of positions. The skill gives Claude six checks to clear before delivery and one closing step.

1. **Confirm the playbook was used.** The file `~/.claude/plugins/config/claude-for-legal/commercial-legal/CLAUDE.md` must have been loaded and quoted. Generic market positions do not satisfy this check.
2. **Confirm the order of work.** The deal-breaker has to have been checked first.
3. **Look at each issue's fix.** Every issue needs specific replacement language.
4. **Review the severity ratings.** Risk levels should be calibrated, which the checklist glosses as "not everything is Critical".
5. **Find the approver's name.** The review must name who approves, and "escalate to legal" is not enough.
6. **Account for the other party.** Whether the counterparty is a big company or a startup ("BigCo vs. startup") affects what is worth fighting over, so that context must have been considered.

After the checks, end the review with the next-steps decision tree, a set of options for what to do now, as defined under `## Outputs` in the plugin's CLAUDE.md. Five branches come as defaults: draft the X, escalate, get more facts, watch and wait, and something else. Claude is told to tailor them to what the review just produced, since they are "a starting point, not a lock-in". The lawyer then picks a branch.